A curriculum director overseeing grades 3 through 12 asks how generated math lessons change as students get older, in schools that do not use Illustrative Mathematics (IM).

The math reference of Anthropic's `k12-lesson-plan-creation` skill sets an approach per grade band for lessons that are not IM-confirmed. All bands share the sequence Launch → Explore → Discuss → Synthesize → Exit Ticket.

- **Grades 3–5:** problem-based with gradual release, and array/area models in the Discuss phase.
- **Grades 6–8:** problem-based, using ratio tables, double number lines and coordinate graphs.
- **Grades 9–12:** mathematical modeling, with notation formalized in Synthesize, not in Launch.

When the director reviews a tenth-grade plan built on these instructions, formal notation should appear near the end of the lesson. In a fourth-grade plan, arrays or area models should appear during the discussion.